`echo ~/workspace` prints the full path to use as the working directory of a self-hosted Claude Managed Agents (beta) worker on macOS. The full path is needed because the SDK doesn't expand `~`. The home-directory location is needed because the macOS root volume is read-only, so `mkdir` can't create `/workspace`. Create the directory before starting the worker.

```bash
mkdir ~/workspace
echo ~/workspace
```

In Python, pass the printed path as `workdir` on `EnvironmentWorker`.